A HIPAA-ready API organization is the Claude API configuration to use for API workloads that need Covered Models under Anthropic's Business Associate Agreement (BAA). It operates with standard retention, so applications can call Covered Models (models requiring 30-day data retention), including Claude Fable 5. The Anthropic account team sets one up for organizations that don't have it yet. Claude Code is an exception: on a HIPAA-ready API organization it isn't an Eligible Service, meaning the BAA doesn't cover it there.